`kubectl apply` deployments of an old Claude Enterprise MCP tunnel marked "This is a beta tunnel" are removed without `helm uninstall` and without the `&&` that precedes it in the Helm version. Scale down and wait, using the old install's name (`mcp-tunnel` by default, not the new install's `mcp-tunnel-3`):

```bash
kubectl -n mcp-tunnel scale deployment/mcp-tunnel --replicas=0
kubectl -n mcp-tunnel wait --for=delete pod --timeout=330s \
  -l app.kubernetes.io/instance=mcp-tunnel,app.kubernetes.io/component=gateway
```

With the pods gone, delete the resources in that install's manifests from the cluster.